**A new skill version cannot rename the Skill**

Uploads sent through Create Skill Version on the Claude API (`POST /v1/skills/{skill_id}/versions`) have to resolve to the same slug as the Skill's first upload. That first upload fixed the slug at creation, using its SKILL.md frontmatter `name` (or the directory enclosing SKILL.md), and the value stays unchanged afterward. The `SkillVersion` object in the response reports this immutable kebab-case slug in its `name` field.